A freelance illustrator has started using an AI assistant for client pitches and tells a friend she wants to "get good at it." Pressed on what good means, she can only say "faster." She lacks a yardstick for the skill she is trying to build.

Anthropic's AI Fluency Framework gives her one. It defines AI Fluency as the ability to interact with AI systems in ways that are effective, efficient, ethical, and safe. Speed speaks to just one of those four qualities, efficiency. After a pitch, she can ask four questions of her exchange with the AI: was it effective, was it efficient, was it ethical, and was it safe? Claude Academy's course AI Fluency for Creative Work introduces this definition in its lesson "The 4D Framework."